An operations engineer wants a ceiling on how long any customer of a Claude API agent can be kept waiting. The Python `run_task()` loop in the Claude Cookbook's latency optimization guide sets three stops: a turn cap on model calls, a deadline from `TIME_LIMIT`, and `max_tokens`. One call before the cap, it appends a last-call message to the tool results.

```python
deadline = time.perf_counter() + TIME_LIMIT
while len(calls) < desk_agent.TURN_CAP:
    try:
        m, marks = timed_stream(..., max_tokens=MAX_TOKENS, deadline=deadline)
    except TimeoutError:
        break
    ...
    if m.stop_reason in ("max_tokens", "refusal"):
        break
    ...
    if len(calls) == desk_agent.TURN_CAP - 1:
        results = [f"{r}\n\n{desk_agent.TURN_CAP_MESSAGE}" for r in results]
```

`timed_stream` and `desk_agent` are notebook helpers. A timeout, or a `stop_reason` of `"max_tokens"` or `"refusal"`, ends the task and counts as wrong. The engineer should set each stop above what healthy tasks need; the guide used 16 calls, 60 seconds and 16,000 tokens.